"SKILL 3: Optimization Function Selection" is a reference file, `03-optimization-function.md`, inside the scientific-problem-selection skill of the bio-research plugin in Anthropic's GitHub repository anthropics/knowledge-work-plugins. It helps scientists articulate how their project should be evaluated and define what success means for it. The file builds on Skill 2, which focuses on a project's likelihood of success (the X-axis), and turns to the project's impact if it succeeds (the Y-axis).